**An agent of ours looped overnight on Claude Managed Agents. Is there a setting that stops one session from running up the bill, and can I apply it to the sessions already running?**

The setting you want is the session budget, an optional hard spend ceiling passed in the `budget` field when the session is created. In the Python SDK, a $40 ceiling (the amount is in cents) looks like this:

```python
session = client.beta.sessions.create(
    agent=AGENT_ID,
    environment_id=ENVIRONMENT_ID,
    budget={
        "type": "limit",
        "max_list_cost": {"amount": "4000", "currency": "USD"},
    },
)
```

Sessions that were started uncapped stay uncapped. The field is create-only, so an update that adds a budget to a session created without one returns a 400. Put `budget` in the code path that creates sessions.